Deep-dive sessions are the format that Anthropic's forward deployed engineering (FDE) team suggests for discovering an agent use case. A series of them brings together business subject matter experts (SMEs) and engineers, and the workflow is observed end to end, with every step, system, and tool captured. The FDE team also recommends recording baseline metrics: volume, cycle time, error rate, and whatever quality measure the team already uses. Those numbers become the value baseline for the use case.